**I run our Claude organization, my home IP changed overnight, and now our own allowlist blocks me. Can I fix it from here?**

Yes, if you're an admin or owner (owner or primary owner in Claude Enterprise) and the checkbox that allows access to the settings page from any IP address was selected. IP allowlisting, in beta, then leaves that page reachable.

Open the Claude Console or Claude in a browser and click **Open IP allowlist**. You can also go straight to the Security page, or to **Organization and access** in claude.ai. Click **Add it** to list your current address, or switch the allowlist off. Then click **Save** and confirm. Allow up to 15 minutes for access to come back.